**Headers that stay the same on AWS and Google Cloud**

Code that creates Claude Managed Agents sessions on both Claude Platform on AWS and Google Cloud (Anthropic managed) can share part of its header setup. In the curl examples for POST `/v1/sessions`, the value `application/json` is sent on both platforms under `Content-Type`. The date `2026-10-21` is sent on both under `anthropic-version`. The string `managed-agents-2026-04-01`, which marks the beta, is sent on both under `anthropic-beta`.